The policy-monitor skill in Anthropic's privacy-legal plugin (anthropics/claude-for-legal) is meant to run weekly, but the plugin does not run it on a timer by itself. Scheduled execution requires a scheduled-tasks integration, and that integration is not bundled with the plugin. Users are told to create a recurring reminder in a scheduler of their own, such as a calendar, a task manager or CI, to run `/privacy-legal:policy-monitor` every week.